**Who runs the MCP Security Interest Group?**

Two facilitators lead the Model Context Protocol (MCP) Security Interest Group, the community group that acts as the first stop for MCP-specific security topics. They are Den Delimarsky, whose GitHub handle is @localden, and Paul Carleton, whose GitHub handle is @pcarleton. Both are from Anthropic, and both hold the group's initial term. Ahead of each monthly call, the facilitators post a call for agenda in the `#security-ig` channel on the MCP Contributors Discord, where anyone can add a topic.